Say a lead agent in Claude Managed Agents (beta) needs a code reviewer and a test writer, both listed by the developer and both carrying their own system prompts and tools. After the reviewer reports, the lead agent wants to ask it a further question. Either need, listed specialists or follow-up after a report, points to subagents. The developer can list and stream the session thread in which each one works. The chain stops there, as delegation goes a single level down.